Before storing a long-lived static token as a vault credential for an agent's MCP server, check whether the service supports OAuth. If it does, prefer a credential that comes with a refresh token. For vault credentials configured through the beta Anthropic Terraform provider's `anthropic_beta_vault_credential` resource, the credential to choose in that case is `mcp_oauth`.